Zero failed API calls from context overflow, reached overnight, was one immediate result reported in an Anthropic customer case study. Those failures, caused by requests too large for the model's limit, had repeatedly broken an investment bank's workflows until then. Its CEO, Ori Eldarov, said the firm basically never ran out of tokens afterward and stopped seeing the error. The change that produced this was OffDeal's switch to the Claude Agent SDK.